**`BetaAcademyEnrollment` and the List Academy Enrollments response**

`BetaAcademyEnrollment` is the object that fills the `data` array returned by List Academy Enrollments (`GET /v1/organizations/academy/enrollments`), a beta Claude API endpoint. Beside `data`, the response has a `next_page` token. Each object describes a member's progress in one Claude Academy course through nine fields, shown below, with `type` set to `"academy_enrollment"`. The endpoint serves only Claude Enterprise organizations, not Claude Platform (Claude Console) organizations or ones with HIPAA readiness enabled.

```json
{
  "data": [
    {
      "id": "acen_01HXYZABCDEFGH",
      "actor": {
        "email_address": "user@example.com",
        "type": "user_actor",
        "user_id": "user_01WxYzAbCdEfGhJkMnPqRsTu"
      },
      "badge_issued_at": "2026-12-08T18:04:10Z",
      "course_id": "acco_tk9do23ky8ac",
      "course_title": "Claude Code 101",
      "created_at": "2026-12-03T16:20:00Z",
      "status": {
        "type": "enrolled"
      },
      "type": "academy_enrollment",
      "updated_at": "2026-12-08T18:04:10Z"
    }
  ],
  "next_page": "next_page"
}
```